**3D Secure (3DS) verification on Claude purchases**

3D Secure verification, abbreviated 3DS, is an authentication process that some transactions require when paying Anthropic for Claude. Where it applies, the cardholder must complete it successfully. The process may involve entering a one-time password sent to the cardholder's registered mobile device, or confirming the transaction through the bank's app or website. Incomplete 3DS verification is one of the common factors behind a declined card.